**Q: Some days I want terse answers from Claude Code and other days I want explanations with the code. I was about to add "be brief" to CLAUDE.md and delete it when my mood changes. Is there a better way?**

An output style fits that better. CLAUDE.md holds facts and rules about your project and is always loaded. An output style holds a role, tone, and response format; one style is active at a time, and you can switch whenever you want.

Ask what the instruction is about. If it's true of the project whatever style you're in, like build commands or coding conventions, it goes in CLAUDE.md. If it concerns the response itself and you might want it off again (length, format, how much Claude explains, or a different role such as a writing assistant), use an output style.